**Filling in a feature matrix for Claude Platform. What goes in the "zero data retention" and "HIPAA" cells for data residency?**

Put "Eligible" in both cells, with a qualifier on one. Data residency, the feature that controls where Claude inference runs and where data is stored, has this data handling status:

| Item | Status |
| --- | --- |
| Zero data retention | Eligible (restrictions apply to Covered Models) |
| HIPAA | Eligible |

The Covered Models restriction is attached to zero data retention, so keep it in that cell rather than shortening the entry to a plain yes. If your matrix has a column for scope, the applicable endpoint is `/v1/messages` with `inference_geo`, meaning a Messages API request that carries the parameter for choosing an inference geography.